# Troubleshooting dynamic workflow runs in the Python Agent SDK

These entries cover Claude Code dynamic workflows, where Claude writes a JavaScript orchestration script that the Workflow tool runs in the background.

**Symptom: the result is not the finished report, or your summary prints twice.**
A background workflow spans two turns, the launch and then the final turn after completion, and `query()` emits a `ResultMessage` for each. Code that stops at the first one misses the final result. Store the newest values and print once the stream ends:

```python
async for msg in query(prompt=prompt, options=options):
    if isinstance(msg, ResultMessage):
        info["result"] = msg.result
        info["cost_usd"] = msg.total_cost_usd
```

**Symptom: a claim that a verifier confirmed shows up as contradicted.**
In the Claude Cookbook fact-check workflow, each `"confirmed"` verdict goes to its own skeptic agent, which opens the cited document again and attempts to refute the confirmation. If the quoted citation does not really back the claim, the verdict is changed to `"contradicted"`.

**Symptom: the report is stricter than you expected.**
Skeptic passes can object to claims that are largely supported, and one run may confirm what another flags. In the investor-update example, a survey confirms the 12,400 figure, but no document gives an earlier baseline for the word "grew". A skeptic may also dispute calling a six-hour outage "brief". This is the adversarial check working. An overly strict flag takes a person a minute to review, whereas a lenient pass damages credibility with investors.

**Symptom: you cannot tell how the agents were organized.**
Read the script. The Workflow tool result contains the path of the saved `.js` file, so capture it during streaming and open it afterward. Matching `Script file: (.+?\.js)` against the result text works for a demo but is not a stable API.